**Reviewing a pull request in code you don't know well**

A developer who is asked to review or summarize a pull request, especially one in an unfamiliar part of the repository, can hand it to Claude Code, Anthropic's coding agent. First authenticate the GitHub CLI, a step that is needed only once:

```
gh auth login
```

After that, give Claude Code the link to the pull request and follow up with whatever you want to know, for example "is the error handling solid?". The command that takes the link is `/pr`, as in `/pr https://github.com/example/api/pull/4471`.